Failed API requests in the latest Claude Platform `ant` CLI can trace back to an unusable profile when no key or token is piped in. A missing profile named by the `ANTHROPIC_PROFILE` variable causes failure unless the shell has `ANTHROPIC_API_KEY` or `ANTHROPIC_AUTH_TOKEN` set. Naming it on the command line has no such exception: a missing profile fails, and so does a signed-out one with no federation settings. That stricter behavior belongs to `--profile`.